**Wait tool definition: what's required, what's optional?**

On the Claude API, the wait tool lets Claude wait for the result of an async tool call. Its entry in `tools` has two fixed fields: `type` is always `wait_20261101`, and `name` is always `wait`. The smallest entry is:

```json
{ "type": "wait_20261101", "name": "wait" }
```

Two more fields are optional. `max_wait_seconds` states the longest that a single wait can last, and `cache_control` behaves as it does on any other tool. With a limit set, the entry looks like this:

```json
{ "type": "wait_20261101", "name": "wait", "max_wait_seconds": 600 }
```

Since the name is fixed, a custom tool of yours called `wait` can't sit in `tools` beside it and needs a different name.